**We call Claude through Amazon Bedrock's Messages API. Which models can pick up a paused turn with a resumption token?**

On Amazon Bedrock, Resumable Messages (which let a long assistant turn pause and continue in a later request) are in beta on the Messages API for ten models:

* Claude Fable 5.1 and Claude Fable 5
* Claude Mythos 5.1 and Claude Mythos 5
* Claude Opus 5.5, Claude Opus 5, and Claude Opus 4.8
* Claude Sonnet 5.5 and Claude Sonnet 5
* Claude Haiku 5.5

The feature is not available in AWS GovCloud. This list belongs to the offering named Amazon Bedrock; the separate Amazon Bedrock (bedrock-runtime) offering has a model list of its own.